Automatic file type detection is available in the Claude Files API for uploads that omit the `files-api-2025-04-14` beta header. A developer uploading a mix of PDFs and images can send each file part unlabeled and let the API work out the type, or can still label it. An integration that continues to send the beta header has no such option, since under it each uploaded file part requires a `Content-Type`.